**Attributing thinking progress early**

A progress indicator is most useful before Claude Code has produced any reply, but it needs to know which sent message it belongs to. The TypeScript Agent SDK supplies that link from v0.3.260. Provided the message was sent with a `uuid`, the identifier comes back on every frame that reports thinking progress in the turn, not merely on the first. Those are the `thinking_tokens` frames, and the field to read on them is `user_message_uuid`.